So that a summary request shares the prompt cache with the chat it summarizes, the Claude Cookbook's traditional compaction example passes the main chat's system prompt, `self.system_message`, on that request too. The summary instructions, `SESSION_MEMORY_PROMPT`, go in a final user message after the history, which the `add_cache_control` helper marks for caching. Output is capped at 5000 tokens, and `MODEL` is `"claude-sonnet-4-6"`. In the Python recipe "Session memory compaction", this call lives in the `compact()` method:

```python
client.messages.create(
    model=MODEL,
    max_tokens=5000,
    system=self.system_message,
    messages=add_cache_control(self.messages)
    + [{"role": "user", "content": SESSION_MEMORY_PROMPT}],
)
```